**`AnthropicFoundry` compared with `AnthropicBedrockMantle`**

`AnthropicFoundry`, the Foundry client in the Anthropic Python SDK, still sends its key as `X-Api-Key` in the release for Claude API version `2026-10-21`, although the standard client moves to `Authorization: Bearer`. `X-Api-Key` is also the header for `@anthropic-ai/foundry-sdk`, C# `AnthropicFoundryApiKeyCredentials`, Go `foundry.ClientConfig` (or `ANTHROPIC_FOUNDRY_API_KEY`), Java `FoundryBackend`, PHP `Anthropic\Foundry\Client` and Ruby `Anthropic::FoundryClient`. `AnthropicBedrockMantle` already sent a bearer token, as did `@anthropic-ai/bedrock-sdk`, C# `MantleAwsClientOptions`, Go `bedrock.MantleClientConfig`, and Java `BedrockBackend` and `BedrockMantleBackend`.